`HTTPS_PROXY` and `NO_PROXY` are among the proxy and mTLS environment variables honored in a Claude Code self-hosted environment (public beta on Team and Enterprise plans, off by default). Both the runner, which executes cloud sessions on your hosts, and the optional autoscaling orchestrator read them, so set them in each process's environment. They cover control-plane calls, the built-in clone for HTTPS remotes, and the WebSocket of the orchestrator's SCM connector, although that connector isn't available. Sessions inherit the variables from the runner.